Six Claude models sit behind the router of a SQL analytics assistant, and the engineer writing its integration tests needs expected results for every hop that involves Claude Fable 5.2.

Preserved thinking on the Claude API runs a model check on each replayed `thinking` block: it asks whether the current model reads blocks from the model that produced it. Tests on the Claude API on 2026-11-25 found the relationship one-way. Claude Fable 5.1, Claude Opus 5.5, Claude Sonnet 5.5, Claude Haiku 5.5 and Claude Opus 5 all dropped Claude Fable 5.2's blocks and returned HTTP 200. Claude Fable 5.2 read blocks from each of those five.

With the feature's beta header on, tests can inspect `input_transformations`, the list of such changes. It was `[]` for hops onto Claude Fable 5.2. Hops away report entries of this shape:

```
{"type": "thinking_dropped", "reason": "model_binding_mismatch", "path": ...}
```